# Design note: the egress gateway across upgrades of self-hosted Claude Managed Agents

A Kubernetes deployment of self-hosted Claude Managed Agents that uses the egress gateway has up to two things to keep aligned with the server release. One is an image tag, and the other is a pair of Service names.

## Image tag

The gateway's image has to be built and pushed for each upgrade. Give it the same tag as the new release's other images. This step applies to every Kubernetes deployment that uses the gateway, whichever release it first installed.

## Service names

The second concern belongs to deployments first installed at 0.15.0 or earlier. Those releases use the name `cma-onprem` where later ones use `cma-server`. The server values file can set `earlierNames: true`, and the Kubernetes objects then keep their earlier names through every upgrade. The `cma-server` namespace and the `cma-server-image` image are outside the setting's reach.

In such a deployment, every sandbox values file that sets `egress.mode: gateway` must name the server's two Services. If a file leaves them out, `helm upgrade` fails. The values depend on the server's setting:

| Server values file | `serverService` | `serverEgressService` |
| --- | --- | --- |
| `earlierNames: true` | `cma-onprem` | `cma-onprem-egress` |
| `earlierNames: false` | `cma-server` | `cma-server-egress` |

Both keys sit under `egress.gateway`. A sandbox values file for a server that keeps its earlier names adds this block:

```yaml
egress:
  gateway:
    serverService: cma-onprem
    serverEgressService: cma-onprem-egress
```

The requirement is per file, so a deployment with several gateway-mode sandbox values files repeats the block in each one.